**A conversation about approval gates**

Two engineers were planning a database maintenance agent on Claude Managed Agents, which is in beta under the header `managed-agents-2026-04-01`.

**Ines:** Our index rebuild takes minutes, and users can't ask the agent anything meanwhile. What changes that?

**Tom:** Async tools. The agent writes short scripts and makes its tool calls from them, so it can carry on with other work and reply to messages while a call runs.

**Ines:** We make a person approve the step that drops a table. How does the client spot it?

**Tom:** By the call's event. If an `agent.tool_use`, `agent.mcp_tool_use` or `agent.custom_tool_use` event has `evaluated_permission` set to `ask`, the client reviews the call and sends `user.tool_confirmation` with the decision. It goes on reading the stream during the review. In our Go service the field is `EvaluatedPermission`, as in C#, while Java and PHP use `evaluatedPermission`.

**Ines:** And the agent is paused until the reviewer decides?

**Tom:** No. A call that waits on us doesn't stop the agent's other work. The approval holds that one call only. If we count on it to hold back an action, we have to design with that in mind.

**Ines:** Could the reviewer let several requests pile up and decide on them together?

**Tom:** The client shouldn't wait for more calls to appear. The server can hold back a call until we answer others, so each one gets its answer on its own. We also need handling for all of the agent's custom tools and for every call that can need confirmation, beyond the table drop.